The `effort` field in a Claude Code subagent's definition picks the effort level that the subagent runs at. Without another level set, a subagent or teammate inherits the level you choose in the session or pass with the `--effort` flag, but only when it runs on the same model as the main conversation. On a different model, the session's level doesn't carry over. A set `CLAUDE_CODE_EFFORT_LEVEL` takes priority over the definition's `effort`, and a `maxEffortLevel` setting or organization effort cap still limits it.